**Q: Quick check: I need my own IronFlock account and an API key before Claude can use the IronFlock connector, right?**

Right. The IronFlock connector in the Claude marketplace requires both an IronFlock account and an IronFlock API key. The listing also explains how access is controlled once you are connected. Two things govern it: scoped API keys, and the user permissions that already exist in IronFlock. So what Claude can reach in your industrial projects, machines and devices through the connector depends on the scope given to the key you supply and on the permissions already set for the IronFlock user.